**How to establish hours for the labor and machine lines (quote-build skill, Claude for Manufacturing)**

The quote-build skill prices labor one operation at a time: setup hours plus run hours at the quoted quantity, multiplied by the labor rate. The hours come from a ranked ladder of evidence kept in `hours-ladder.md`.

**Step 1. Pick one rung for each operation.** A single rule is never applied to the whole job. Take the first rung that is available:

- a current-revision routing, cited;
- otherwise, recorded closed-job actuals;
- otherwise, hours derived from the confirmed geometry estimate;
- otherwise, first principles, naming what would firm the hours up.

**Step 2. Set aside superseded routings.** In the skill's words, a routing for a superseded revision "is not an estimate of anything." Show it as superseded and never price from it.

**Step 3. Keep setup and run apart.** The two are carried separately at every rung. When a record offers only a lumped total, its split is unknown: say so, and never re-amortize the total across a different quantity. For the arithmetic of quantity breaks, use the highest rung that does carry a split, and place the lumped figure beside it at the quantity it came from.

**Step 4. Record the basis.** The rung, the path and the cutting-data basis go on the internal sheet next to the line.

**Step 5. Reuse the hours for machine and burden.** That line is machine time × a rate covering the machine's cost of ownership. The rate cites where it came from and the time cites its rung. The time is the same setup and run hours used for labor, never a second estimate of them.